A help desk technician gets three tickets in one morning. One colleague says the Claude panel appears in Google Docs but nothing ever finishes. Another wants to speak prompts aloud. A third wants to pass a task from a spreadsheet to a deck, as he saw done between Excel and PowerPoint.

All three are current limits of the Claude for Google Workspace beta. The extension supports Chrome, Edge, and Safari. Firefox is not supported: the sidebar loads but actions do not complete, so the technician checks the first colleague's browser and moves her off Firefox. Voice dictation is not available in the sidebar, so prompts are typed. "Work across apps", which hands a task between Excel, Word, and PowerPoint, is a Microsoft 365 feature and is not available in Google Workspace.